Exit code 1, a distinct message and an unchanged file are the expected results when the claude-agent-sdk-python version validator receives `latest`/`stable`, `next`, `2.1`, `v2.1.207` or a quote-breakout string. A concrete version, by contrast, causes the file to be written. According to the verify skill in that repository, all of these validator behaviours can be reached from one command, `update_cli_version.py <version>`.